A logistics developer's assistant looked up two shipments at once, and now she has two answers to hand back to the model. She wonders whether both can travel in one turn.

They can. In Model Context Protocol (MCP) sampling, a `SamplingMessage` (a message to or from an LLM API) accepts an array as `content`, so one `user` message can hold several `tool_result` blocks. Each block names the tool call it answers through `toolUseId`:

```json
{
  "role": "user",
  "content": [
    {
      "type": "tool_result",
      "toolUseId": "call_123",
      "content": [{ "type": "text", "text": "Result 1" }]
    },
    {
      "type": "tool_result",
      "toolUseId": "call_456",
      "content": [{ "type": "text", "text": "Result 2" }]
    }
  ]
}
```

Each `toolUseId` MUST match the ID of an earlier tool use. `SamplingMessage` is deprecated as of protocol version 2026-07-28 (SEP-2577) and remains specified for at least twelve months.